**The `setup` service in the MCP tunnel Compose file**

`setup` is the Docker Compose service that runs the setup component of a Claude Enterprise MCP tunnel stack. It uses the proxy's image from `PROXY_IMAGE` with the entrypoint `/setup`, belongs to the `setup` profile, and mounts the whole `./data` directory. The `*hardening` reference pulls in the file's shared security settings.

```yaml
  setup:
    <<: *hardening
    image: ${PROXY_IMAGE:?}
    entrypoint: ["/setup"]
    command:
      - init
      - --api-url=https://api.anthropic.com
      - --output=dir:/data
      - --transport=relay
      - --tunnel-id=${TUNNEL_ID:?}
      - --tunnel-domain=${TUNNEL_DOMAIN:?}
      - --skip-token
      - --register-ca
    volumes:
      - ./data:/data
    profiles: ["setup"]
```